Gerund, noun phrase and action-oriented are the three styles for naming an Agent Skill. The table shows the same two Skills in each style.

| Style | Examples |
| --- | --- |
| Gerund form (verb + -ing) | `processing-pdfs`, `analyzing-spreadsheets` |
| Noun phrase | `pdf-processing`, `spreadsheet-analysis` |
| Action-oriented | `process-pdfs`, `analyze-spreadsheets` |

Anthropic suggests considering gerund form, since it clearly describes the activity or capability that the Skill provides. Noun phrases and action-oriented names are acceptable alternatives.